**A colleague keeps saying "control plane" and "data plane" when we discuss Claude Managed Agents. I'm new here. What do those mean, and which one is my Java code?**

The two terms split the work by kind. The control plane is the creating and updating of agents and environments. The data plane is the running of sessions against an agent that already exists.

In the recommended division, Anthropic's `ant` CLI owns the control plane: agents and environments are version-controlled files synced with `ant apply`. Your application owns the data plane, so your Java code calls `client.beta().sessions().create` with the stored agent ID. When you must provision programmatically, the Java SDK can create agents too, but in production that call goes in setup, not in the request path.